# Self-Test: The Files API and Agent Skills After Beta

The Files API stores uploads at the `/v1/files` endpoints, and the Skills API at `/v1/skills` manages Agent Skills. Both left beta on the Claude API on August 19, 2026. Try each problem before reading its answer.

**1. A service still sends `files-api-2025-04-14` to `/v1/files`. Does it fail?**
It keeps working, and the API returns the previous response format.

**2. A developer wants an upload to expire. What should the request look like?**
It should omit the `files-api-2025-04-14` header, which selects the current format, and set `expires_in_seconds` when uploading. File objects in that format report `expires_at`.

**3. An application knows three file IDs and wants only those from a listing. Which feature applies?**
The list call in the current format accepts an `ids[]` filter.

**4. How does a client move through a long file list in the current format?**
Pagination uses `page` and `next_page`.

**5. A Messages API request refers to a file uploaded earlier. Is the Files beta header required?**
No. The requirement ended for those Messages requests as well as for the `/v1/files` endpoints.

**6. A Messages API request loads a Skill through the `container` parameter with no `skills-2025-10-02` header. Is that valid?**
It is valid. The header is no longer required there or on `/v1/skills` requests.

**7. Must an integration remove `skills-2025-10-02` right away?**
No deadline comes with the change, and requests that include the header continue to work unchanged.

**8. What needs checking before the Files header is removed from `/v1/files` calls?**
Check the code that reads responses, because removing the header switches those calls from the previous format to the current one.